**Signing in when a gateway demands its own key**

Yuki's company puts every internal service behind a gateway that requires an `X-API-Key` header. Her build server also uses OAuth, and sign-in from Claude Code fails because the OAuth requests reach the gateway without the key.

Claude Code v2.1.299 or later can sign in to a Model Context Protocol (MCP) server through such a proxy. Yuki first configures the header under the name the proxy reads, using `--header`, the `headers` field, or a `headersHelper` (a command that generates headers). If managed MCP or a plugin supplied the server, her administrator or the plugin's author would have to add it. Then she signs in from her shell:

```bash
claude mcp login <name>
```

She keeps `Authorization` out of the configured headers. Claude Code treats a configured `Authorization` header as the server's credential and doesn't fall back to OAuth for that server.